Claude working in one of your projects can't, by default, read a different project or manage that project's threads; the exception is when you allowed access in Claude Duet. To permit it, open the project you want reachable, go to the General section of its **Project settings**, and turn on **Let Claude access this project from elsewhere**. Projects, where Claude coordinates related tasks as threads, are a public beta on Pro, Max, Ultra, Team, and Enterprise.